Edits to `allowed_inference_geos`, the workspace list of allowed inference geos, reach agents that already exist in Claude Managed Agents (beta). Once the list stops allowing an agent's `inference_geo` pin, no new session can be created from that agent, and its running sessions refuse further turns. A pin that was valid when set gets no exemption. The API checks the pin when it is set, at session creation and on each turn, since workspaces rely on these checks for compliance and data residency.